**Any gotchas when parsing `admin_connector_request_resolved` from the Activity Feed?**

Two are worth coding for.

First, the activity never says that a block, which bars a connector from member requests, was set or removed. Setting one records `decision` as `dismissed`, the same value a denial gets. Removing one on its own records `approved` with `resolved_count` at `0`.

Second, `mcp_server_id` identifies the directory connector that the request was for. It isn't a connector's `id`, and a decision made in claude.ai can carry an older identifier.

Current blocks are readable at `GET /v1/organizations/connector_request_blocks` in the Admin API's Connectors API. That Claude Enterprise beta needs `anthropic-beta: ce-connectors-2026-09-16` and is unavailable with HIPAA readiness enabled.